A `tool_result` block is required for every browser `tool_use` in a manual loop over the Anthropic TypeScript SDK's beta browser toolset (`browser_toolset_20260801`), including calls the loop never executes. After one browser action fails or is refused, the turn's later browser actions are skipped, and each skipped call is answered with an error result that carries its `tool_use_id` and `toolset_name`.

```ts
const { id: tool_use_id, toolset_name } = use;
results.push({
  type: 'tool_result',
  tool_use_id,
  toolset_name,
  is_error: true,
  content: 'Not executed: an earlier action in this turn failed.',
});
```